**Choosing a Claude Code mod element from the job it has to do**

Start from what should appear on screen, and the element for a Claude Code mod follows. A picture calls for one of four: `Raster`, `Svg`, `Image` or `Client`. Collecting something from the user is the job of `Button`, `Input` or `Select`. When several elements need laying out, wrap them in `Box`. Source code, or a change to it, goes to `Code`. For words, the choices are `Text`, `Markdown` and `Link`. Elements are the building blocks from which a mod draws its whole interface.